**One laptop logs `sessionStatusLine.platformOverrides ignored`. The rest of our fleet is fine. What's different about it?**

That laptop runs an older build. Versions of Claude Desktop before 4.16336.0 write `sessionStatusLine.platformOverrides ignored` to `main.log`, and the remedy is to update Claude Desktop on that device. The message concerns the `sessionStatusLine` key, which turns on the status line, your organization's own line of text above the message box in Claude Desktop on third-party (3P). Keep two version numbers apart: the status line feature itself needs 4.4212.0 or later, while this log message comes from anything older than 4.16336.0. After updating, restart the app and search `main.log` in the logs directory for `sessionStatusLine` once more.